**When `gate.yml` runs and what it verifies**

`gate.yml`, the hard gate in Anthropic's pr-review-crew quickstart, lets your own GitHub App set the `review-crew / people` approval check. It runs from the default branch when each review run starts, while the check waits, and again once that run ends. The gate checks the review run's file, pull request, branch and head. It works out the critical areas afresh from the default branch and GitHub's own list of changed files, treats a changed base as doubt, and never lowers a count the App set earlier.